**Q: The edited reference image came back and I'm not sure about it. What are my choices in QuickDesign, and what does each cost?**

At Gate 2, where you approve a banana edit (a Nano Banana image edit) before it goes to the Seedance R2V reference-to-video model, the QuickDesign skill in anthropics/claude-plugins-community offers a picker with three options.

"Looks good — proceed (Recommended)" runs Seedance R2V with the edit, at ~480 credits. "Regenerate with tweaks" lets you say what to change in the prompt, at ~12 credits per retry. "Cancel this segment" skips the edit and reuses the original source reference instead, at 0 extra cost.